**I'm about to send my team a status board that Claude Code built on top of my connectors. Some of them probably haven't set those connectors up. How do I keep them from staring at blank boxes?**

Ask Claude to include a fallback message in each live section that names the connector the section needs. By default, a connector-backed Claude Code artifact (a page on claude.ai that fetches data through MCP connectors) uses each viewer's own connections. A teammate who lacks one then sees what to connect in place of an empty section. For example:

```text
In each live section, add a fallback message that names the connector it needs.
```

Connector calls from artifacts work on Pro, Max, Ultra, Team, and Enterprise plans with Claude Code v2.1.209 or later.